AI Fluency for Scientists, a beta course on Claude Academy, is intended for working scientists in the life sciences. It addresses bench, computational and clinical researchers, and it assumes no previous experience with AI. Individual lessons are short, taking 2 to 7 minutes each, and most of them are hands-on exercises that the learner carries out in Claude.